**Leaving Claude Opus 5.5 mid-conversation. Which target models keep its thinking?**

Six other models read the `thinking` blocks that Claude Opus 5.5 produces: Claude Fable 5.1, Claude Mythos 5.1, Claude Fable 5.2, Claude Mythos 5.2, Claude Opus 5.6 and Claude Sonnet 5.6. No other model does, and the rule holds on every platform that offers both models. If you switch to a model outside that set, the API drops the Claude Opus 5.5 blocks from that request with the reason `model_binding_mismatch`, meaning the current model cannot read them. The request still returns 200 whether `prefix_mismatch_behavior` is `"error"` or `"drop_block"`.